**Company-wide rollout of a Claude Code plugin: the roles**

A company-wide rollout of a Claude Code plugin involves three parties: the marketplace owner, who operates the catalog of plugins; an administrator, who controls managed settings; and each person who uses Claude Code. The administrator is optional. In a rollout without one, each person adds the marketplace and installs the plugin themselves, with commands such as these:

```text
/plugin marketplace add your-org/your-marketplace
/plugin install code-formatter@your-marketplace
```